**Does a Claude API key have any job left in a self-hosted Claude Managed Agents setup, or can I forget about it?**

It can still have a job, on the server. The server needs an inference credential, which is the secret that authenticates its model calls to your inference provider. The default provider is the Claude API, and a Claude API key can serve as that credential. The server is the component that holds it. The traffic from your applications to your server is a separate matter: those requests are authenticated with the server API key, which setup generates. A deployment that uses the Claude API therefore involves two similarly named keys, the Claude API key for server-to-model calls and the server API key for application-to-server requests.